**Q: Okay, so my helper loop boiled a giant lookup down to one sentence. How do I get that sentence to my main Claude agent without it redoing the lookup?**

Put it in the orchestrator's opening message. On the Claude API, the helper loop is a subagent (a nested messages loop with its own context) and the main agent is the orchestrator. Run the subagent first, keep its one-line finding in a variable, and prefix it with a label, as in this Python line:

```python
opener = f"Precedents (from subagent): {extract}"
```

Here `extract` is the subagent's returned line, such as a row count and median payout from a `search_precedents` tool call. The orchestrator starts with the finding already in hand instead of calling the bulky tool itself, so the ledger never enters its context and that context stays small.